**Headers after a failover in the Claude apps gateway**

If the Claude apps gateway's first upstream (inference destination) fails and a request moves to the second, the second one sees its own fixed headers and none from the first. The same per-upstream headers accompany every `/v1/messages` call, whether it streams or not and whatever the provider. Token counting through `/v1/messages/count_tokens` includes them too, except on `bedrock`. You define them in each upstream's `headers:` map, which all replicas support from Claude Code v2.1.277.